A vendor's translation layer for call-center software trims whitespace and shortens old tool results in the Claude API requests that its clients send. When a 400 error comes back, it substitutes a friendly "please try again" message. Clients retry, fail again and have no clue why.

On Claude models with preserved thinking, such as Claude Opus 5.5, altering an earlier message can invalidate the thinking after it. The request then fails what is called the prefix check and can get a 400 error. Here the alterations happen in the vendor's code, to a history owned by someone else, and clients might be unable to see or repair them.

Code that carries other people's requests should not hide that 400 error. The vendor passes it through to the client. If it ever recovers on a client's behalf, it must say so.